**Worked example: three levels of account control in Claude Duet for Mac**

An admin manages Macs with Claude Duet for Mac installed and works through three goals. Each uses an enforced configuration profile for the preference domain `com.anthropic.aibo.macOS`, since values count only when a profile enforces them.

**Goal 1: only company members sign in.** The admin sets `forceLoginOrgUUID` to list the company's organization. A user outside the listed organizations can no longer sign in. Nothing appears to change on a Mac where the app is still running, because sign-in limits apply the next time the app opens.

**Goal 2: one account at a time.** A designer has two accounts in the app. After the admin sets `disableMultiAccount` to `true`, Claude Duet allows one account at a time and removes the other from the Mac.

**Goal 3: no Claude accounts at all.** Blocking every Claude account takes two parts: `inferenceProvider` or `bootstrapUrl`, plus either `deploymentMode` set to `3p` or `disableDeploymentModeChooser` set to `true`. The admin tests several combinations.

| Keys in the profile | All accounts blocked? |
|---|---|
| `inferenceProvider` set, `deploymentMode` = `3p` | Yes |
| `bootstrapUrl` set, `disableDeploymentModeChooser` = `true` | Yes |
| `inferenceProvider` set, nothing else | No, the second part is missing |
| `bootstrapUrl` set, `bootstrapEnabled` = `false`, `deploymentMode` = `3p` | No, `bootstrapUrl` doesn't count |
| `inferenceProvider` set, `disableDeploymentModeChooser` = `true`, `deploymentMode` = `1p` | No, `1p` lifts the block |

The last two rows show the exceptions. A `bootstrapEnabled` value of `false` cancels `bootstrapUrl` as the first part, and a `deploymentMode` of `1p` lifts a block that the other keys would otherwise create.